A franchise restaurant group generates one kitchen assistant per location from a spreadsheet. The script copies a title column, a summary column and an operations manual into each agent definition, and some cells are blank while others run for pages.

Claude Managed Agents limits the length of an agent's text fields, so the script should check them before calling `agents.create()`:

| Field | Purpose | Limit |
|---|---|---|
| `name` | Human-readable name, required | 1 to 256 characters |
| `description` | Description of the agent, optional | up to 2048 characters |
| `system` | System prompt defining behavior, optional | up to 100K characters |

A blank title falls below the one-character minimum for `name`, so those rows need a fallback such as the street address. A summary longer than 2048 characters must be trimmed to fit `description`. The manual can go into `system` only if it stays within 100K characters. All three limits count characters.